**I'm building a run-history table for our scheduled Claude agents. What fields does a run record give me?**

In Claude Managed Agents (beta), the record of a scheduled deployment's trigger attempt is a deployment run object. It carries `type`, `id`, `deployment_id`, `trigger_context`, `session_id`, `error`, `agent` and `created_at`. This one is a failed run:

```json
{
  "type": "deployment_run",
  "id": "drun_01abc124",
  "deployment_id": "depl_01xyz",
  "trigger_context": { "type": "schedule", "scheduled_at": "2026-05-09T00:00:00Z" },
  "session_id": null,
  "error": {
    "type": "environment_archived_error",
    "message": "environment `env_01abc` is archived"
  },
  "agent": { "type": "agent", "id": "agent_01ghi789", "version": 3 },
  "created_at": "2026-05-09T00:00:01Z"
}
```

The `agent` object gives a type, an ID and a version, and `trigger_context` shows the scheduled time. On a successful run, `session_id` holds the ID of the session that was started.